"Building an AI-native revenue organization," Anthropic's September 15, 2026 guide to rolling out Claude across sales, lists the setup decisions to make before the pilot. There are five: owners, connectors, IT and security, success metrics, and spend visibility. The pilot is the second phase of the guide's three-phase rollout plan, which runs set up, pilot, scale.